**Python question: I set `output_format` and I'm looping over the agent's messages. How do I tell when it's safe to grab the structured data?**

Test three things on each message. In the Python Claude Agent SDK, the data validated against your JSON Schema lives on the result message, so first confirm that the message is a `ResultMessage`. Then confirm that `is_error` is false and that `structured_output` has a value. Import the class with `from claude_agent_sdk import query, ClaudeAgentOptions, ResultMessage`, and put this inside your `async for` loop:

```python
if (
    isinstance(message, ResultMessage)
    and not message.is_error
    and message.structured_output
):
    print(message.structured_output)
```

The error check matters because a run that can't satisfy the schema within the retry limit ends with an error result instead of structured data.